**Do not skip the promote step when the version already matches**

A common pipeline shortcut is to skip promotion if the wanted plugin version is already served. For Claude Enterprise plugins that shortcut gives up control: the pin may have last been set in claude.ai, no field tells you so, and API pins dating from before November 8, 2026, should be treated that way too. Send the Plugins API request each run:

```
POST /v1/organizations/plugins/{plugin_id}
```

Every successful call with your intended `served_version_id` renews the API pin and cancels any wait.